**Grading a team's alerts from incident history**

Resolved incidents show where alerting missed, lagged or misfired. If a person spotted a problem and no alert fired, a new rule can be proposed with a note such as "would have caught INC-311, INC-322". An alert that came long after onset suggests a tighter threshold or window, supported by onset evidence. A rule that kept firing without any incident is a candidate for retirement or a higher threshold. Anthropic's oncall-kit has Claude collect these findings, each with provenance and as uninstalled drafts for human review, in the alert-coverage report of the `oncall-setup` skill's Phase 1 (Mine).